`balanceFactor` is a field on TRES sub-transactions that the `tres-invoice-bill-matching` skill (TRES Finance plugin for Claude Code) reads to set the direction of a match. When the value is negative, the sub-transaction is an outflow, and the skill has Claude look for a bill to close in the connected ERP. When the value is positive, it is an inflow, and Claude looks for an invoice to close instead.